**Same fix for sparse updates on both Fable models?**

*I maintain research agents on Claude Fable 5.1 and Claude Fable 5.2. Users watch a progress pane that stays mostly empty while tools run. Do both models do this, and is the remedy identical?*

Both can go quiet, to different degrees. Claude Fable 5.1 tends to write few progress updates during long tool-calling turns, while Claude Fable 5.2 sometimes writes few during long runs of tool calls. On Claude Fable 5.1 the remedy has two steps: first remove any instruction that holds updates back, then ask for updates explicitly. On Claude Fable 5.2, ask for regular updates. Request an opening line there as well, since that model might make its first tool call without saying what it's about to do.